**`workflow_run_id` on a session thread**

`workflow_run_id` is a string-or-null field on `BetaManagedAgentsSessionThread`, the object describing an execution thread within a Managed Agents session in the Claude API's beta sessions endpoints. It holds the identifier of the workflow run that created the thread. Any thread that was not created by a workflow run shows:

```json
"workflow_run_id": null
```